**I check `event.type == "agent.message"` to catch the beginning of a previewed reply in Claude Managed Agents, and it never matches early enough. What am I reading wrong?**

You are comparing the outer type. With event deltas (beta) enabled, the announcement of an upcoming event has the top-level `type` `event_start`. The type and identifier of the event being announced sit one level down, in an `event` object:

```json
{
  "type": "event_start",
  "event": {
    "type": "agent.message",
    "id": "sevt_01abc..."
  }
}
```

Match `event_start` first, then read `event.type` and `event.id` from that nested object. In the Python SDK, where the loop variable is `event`, those are `event.event.type` and `event.event.id`. A connection emits at most one `event_start` for each `event_id`, so the same preview is never opened twice on that connection.